**Q: Am I right that for my Shopify store the forecast counts cash when the payout arrives, not when the customer orders?**

That's correct. The cash-flow-snapshot skill in Anthropic's small-business plugin tells Claude to pull Shopify orders, payouts and the payout schedule, and to model payout dates rather than order dates.

For a commerce business this is often the largest single inflow, and it does not arrive when the order does. The gap between order date and payout date is the settlement lag, and using order dates makes the forecast optimistic by exactly that lag, every time. The skill's example is a business with USD 40,000 in orders this week and a two-day payout delay, whose 30-day picture is very different from that of a business on a weekly settlement cycle.